**Our search tool returns thousands of rows, and I only need the top five. Do I have to trim them myself to protect Claude's context window?**

With programmatic tool calling on the Claude API, Claude's code can do the trimming. The tool is called from a script in the code execution container (`code_execution_20260120` or later), and the rows go to that script. The code filters and aggregates them, or writes them to files, and only its final output enters the context window. Here that could be just the five rows.

Results from programmatic calls also don't count toward your input or output token usage; only the final code execution result and Claude's response do. Returning only necessary data still helps, since it minimizes processing overhead.